Pre-registering the falsifier is the step taken before a prompt-cleanup round begins in an eval-driven cost-reduction search for a Claude app. The developer names a cost bar and commits to a statement such as "if the cleaned prompt does not come in under a named cost bar, the prompt lever is exhausted here, say so". A miss then closes prompt editing as a cost lever for that app with a recorded finding, and no further round of edits follows.